For 69% of developers, API-related work takes more than 10 hours a week, and testing, development and documentation consume the most time. The figure appears in Anthropic's customer case study on Postman as part of the challenge the company faced. It comes from Postman's own research, the 2025 State of the API report.